**How to get a Home Screen widget from Claude**

The Claude mobile app can make a personal widget for your Home Screen when you ask for one in a chat. The feature is in beta, as announced on December 14, 2026.

1. **Check your plan and device.** Widgets are available to individual accounts on the Pro, Max, and Ultra plans. An iPhone or iPad needs iOS 26.4 or later, and an Android device needs Android 12 or later.

2. **Update the Claude app.** The changelog names this as the way to get started.

3. **Ask in a chat.** Open a conversation in the app and ask Claude to make a widget for your Home Screen.

4. **Allow access if you want the widget to reach further.** Once you allow it, the widget can use a connector or websites, and it can ask Claude. It can do these things even when the Claude app is closed.

5. **Account for usage.** Each time the widget asks Claude, the request counts toward your usage limits. After that, it uses credits if you have credits turned on. Because a widget with access can ask Claude while the app is closed, it can draw on your limits at times when you are not chatting in the app.